Threshold compaction (beta) supports five models from the Claude 4 series. Three are Opus models: `claude-opus-4-8`, `claude-opus-4-7` and `claude-opus-4-6`. The other two are `claude-sonnet-4-6` and `claude-haiku-4-5-20251001`. On any of them, a Messages API request that opts in can have older context summarized automatically when input tokens reach the threshold.